`<message>` and `<categories>` are the two tags that structure the prompt in Anthropic's Python content moderation example for the Claude API. The first wraps the user text under review. The second holds the unsafe categories, meaning the kinds of content that the application wants flagged, with one category on each line.

```python
unsafe_category_str = "\n".join(unsafe_categories)

assessment_prompt = f"""
Determine whether the following message warrants moderation,
based on the unsafe categories outlined below.

Message:
<message>{message}</message>

Unsafe Categories:
<categories>
{unsafe_category_str}
</categories>
"""
```

The opening instruction asks Claude to judge the message against those categories, and this is how the prompt defines the application's moderation needs.